**Budgeting question. A conversation runs ten turns with reasoning on Claude Opus 5, then I set thinking to `disabled`. How should I count the earlier reasoning from turn eleven onward?**

Count it as input. On the Claude Messages API, thinking blocks kept from earlier turns are still billed as input after `thinking.type` changes. Setting `disabled` on Claude Opus 5, which is allowed at `high` effort or lower, stops new thinking in the turn but doesn't make the retained blocks free. Your estimate should also allow for a cache miss, because changing `thinking.type` makes cached messages miss. Thinking block clearing isn't a way around the charge on those requests: combined with thinking off, it returns a 400 error.